**Q: I'm used to seeing "Login expired" in Claude Code, but today the message said my login "reached its time limit". Is that a new kind of problem?**

It's a more specific wording of the same login-expired situation. On Claude Code v2.1.318 or later, when a saved claude.ai login has reached its time limit, the message says `reached its time limit` instead. The change applies to both forms: the interactive message that tells you to run `/login`, and the one shown in non-interactive mode (`-p`).

Recover by running `/login` to sign in again. If you hit it from a `-p` command, start `claude` in the same environment, finish `/login` there, and rerun the command.